**Prompt engineering**

Prompt engineering, as Claude Academy's "Claude with Amazon Bedrock" course defines it, means taking a prompt you have already written and improving it so that it produces more reliable, higher-quality outputs. The work has three parts. You write an initial prompt, you evaluate how well that prompt performs, and then you systematically apply engineering techniques that improve it step by step.